After a reorganization at a design agency, Lukas has to tidy the Zoom account. One staff category needs inspecting, another needs its details changed, and a third belongs to a team that no longer exists.

In the Zoom Accounts API, a single role is addressed at `/roles/{roleId}`, and the HTTP method chooses the action. The Accounts reference of the Zoom plugin for Claude, in Anthropic's `knowledge-work-plugins` repository, lists these under the Roles tag:

```
GET    https://api.zoom.us/v2/roles/{roleId}
PATCH  https://api.zoom.us/v2/roles/{roleId}
DELETE https://api.zoom.us/v2/roles/{roleId}
```

`GET` gets role information (operation ID `getRoleInformation`). `PATCH` updates role information (`updateRole`). `DELETE` deletes the role (`deleteRole`). Lukas uses one method for each of his three cases, substituting the matching role's ID. Scopes are set per operation and often use granular names, so he reads each API Hub operation page first.